**Keeping the app open while Claude works on local files**

Amara, treasurer of a neighborhood sports club, keeps the club's bank statements in a folder on her laptop. She wants to start Claude on them after dinner, quit everything, and look at the result in the morning. She also assumes that, since the folder is on her laptop, all the work happens there.

Both assumptions need adjusting for Cowork, the workspace in Claude that she is using. When a Cowork task is started from the Claude Desktop app, Claude reaches local files through that app, and only while the app is open. Amara should therefore leave Claude Desktop running for as long as the task needs her statements.

As for where the work happens: the files that Claude uses in such a task are processed on Anthropic's servers, even though they are stored on her laptop.